To connect streaming text with finished answers, a debate-practice app generates its own random ID for each reply and pairs things up by arrival time. The pairing table keeps growing because nobody knows when an entry is safe to drop.

Claude Managed Agents already supplies the link. With event deltas (beta) enabled through `event_deltas[]`, three fields hold the same value: `event_start.event.id`, every `event_delta.event_id`, and the `id` of the buffered `agent.message`.

```text
event_start     {"event": {"type": "agent.message", "id": "sevt_01abc..."}}
event_delta     {"event_id": "sevt_01abc...", "delta": {...}}
agent.message   {"id": "sevt_01abc...", "content": [...]}
```

The app can key its reply state on that value and remove the custom IDs. Cleanup is defined as well: the buffered event is the last thing that connection delivers for that `id`, so the preview entry can go as soon as it arrives. If a turn errors or is interrupted first, `span.model_request_end` closes the preview.